Requesting access begins with the use case. An organization identifies which of Anthropic's verification programs covers what it intends to do, then applies to that program. Verification through one of these programs is the condition for using Claude Mythos 5.2, the same model as Claude Fable 5.2 but limited to verified organizations. Among the programs that serve this purpose is the Cyber Verification Program.